# The Claude Compliance API and its integrations

The Claude Compliance API exposes an organization's Claude activity to security and compliance tooling. Claude Enterprise plans and Claude Platform customers can both use it. Security and compliance vendors have built integrations on top of it, so a team can monitor Claude inside the tools it already runs. After an integration is connected, Claude activity arrives in the same dashboards and workflows that the team uses for every other application.

## Who builds integrations

Providers come from these categories:

- DLP (data loss prevention)
- SASE (secure access service edge)
- Data security
- SIEM (security information and event management) and security operations
- Identity
- eDiscovery
- AI security posture management
- AI observability and telemetry infrastructure

A security, compliance or IT platform that has built its own Compliance API integration can apply to join the program.

## What the API returns depends on the product

Two kinds of data need to be kept apart. *Conversation content* is what people and Claude exchange. *Activity feed events* record actions taken in the organization.

Claude Enterprise provides both. Its conversation content includes chats, uploaded files and projects, and its activity feed covers user logins, admin actions and configuration changes.

Claude Platform provides activity feed events, in two groups. Admin and system events include member and workspace changes, API key creation and account settings. Resource events include file creation, downloads and skill changes. Prompts and model responses are not available through the Compliance API for Claude Platform. An integration connected for a Claude Platform customer can therefore report that an API key was created or a file was downloaded, but the API will not give it the text of a prompt.